# Reply to a colleague planning an advisor prototype

You asked three things about the advisor on the Claude API, the beta feature that lets an executor model consult an advisor model for strategic guidance while it works.

First, your choice between the Messages API and Claude Managed Agents won't change the supported models. Both are in beta on the Claude API with the same 19 models: the 15 that Claude Platform on AWS lists, plus Claude Mythos 5.2, 5.1 and 5 and Claude Mythos Preview. What changes is your code. With the Messages API, you add an `advisor_20260301` tool definition to `tools` and read `advisor_tool_result` blocks in the response. With Managed Agents, you set `advisor` in the agent's `multiagent` block and read thread events from the session's event stream. Prototyping both means writing two configurations and two handlers.

Second, be careful with Claude Mythos Preview. The Claude API lists it for both APIs, but Claude Platform on AWS doesn't list it for either. You also mentioned Claude Haiku 4.5 as the executor, and Mythos Preview is missing from the advisors that Haiku 4.5 accepts, so that pairing is out.

Third, you noticed that the advisor tool is eligible for zero data retention and wondered whether that holds for any advisor. Restrictions apply to Covered Models, such as Claude Opus 5.6, which require 30-day data retention unless the organization qualifies to use them with zero data retention. The tool's eligibility doesn't remove that rule, and it holds when the Covered Model is the advisor.